**`.text()` and `.read()` on raw responses**

`.text()` and `.read()` are the methods that return the body of a `.with_raw_response` result in the `anthropic` Python SDK 1.x. They replace the attributes `.text` and `.content` respectively, everywhere those were used on raw Claude API responses. Type annotations that name `LegacyAPIResponse` have to be replaced as well. With the async client, both methods are awaited.

```python
response.text()   # was response.text
response.read()   # was response.content
```